**Choosing which Skills a session loads**

To decide which Skills the main session loads in the Claude Agent SDK for TypeScript, supply either an array of strings or the value `'all'`. Listing `'Skill'` in `allowedTools` is the older approach, which release 0.2.133 deprecated. The recommended replacement had arrived in release 0.2.120 to match the Python SDK: the `skills` option, typed `string[] | 'all'`.

```ts
// deprecated since 0.2.133
const before = { allowedTools: ['Skill'] };

// use instead
const after = { skills: 'all' };
```